A developmental biologist working on zebrafish wants quality metrics for her single-cell RNA-seq run, but the prefixes she has seen for mitochondrial, ribosomal and hemoglobin genes are written for mice and people.

The scverse QC guidelines in the single-cell-rna-qc skill, from Anthropic's bio-research plugin, spell out patterns for only two species: mouse (for example `mt-*`) and human (for example `MT-*`). For any other species they say to adjust the gene name patterns in the script so that they match the organism's gene nomenclature. The correct prefixes should be looked up in Ensembl or in the reference annotation used for the data. These gene groups are identified by how their names begin, so the patterns have to fit the organism. She opens her reference annotation, finds how each group is named, and edits the script's patterns before running QC.